`container.skills` in the Claude Messages API is the list of skills to load in a container, and each entry has three fields. `type` is `"anthropic"` for a built-in skill or `"custom"` for a user-defined one. `skill_id` is the skill's ID, 1 to 64 characters long. `version` is optional, also 1 to 64 characters, and holds a skill version or `"latest"` for the most recent version. A fragment with a placeholder ID:

```json
{
  "container": {
    "skills": [
      {"type": "anthropic", "skill_id": "YOUR_SKILL_ID", "version": "latest"}
    ]
  }
}
```